**What a user on an unlisted network loses**

From an address that a Claude Enterprise organization hasn't listed, a user can't reach the organization in Cowork, Remote Tools, the Office add-ins, Claude in Chrome, the mobile or desktop apps, or Claude in a browser. The same goes for Claude Code signed in with a Claude account, and for connectors and artifacts within those apps. An artifact shared outside the organization is exempt, as are Claude Academy, Claude in Slack, and Claude Design. These are the boundaries of the Claude Enterprise IP allowlist (beta).